**Q: For literature searches, ToolUniverse in Claude is just PubMed, isn't it?**

PubMed, the biomedical literature database, is there, but it has company. The ToolUniverse integration, a desktop extension in the Claude Desktop App, also offers Europe PMC for open access biomedical literature, Semantic Scholar for AI-powered literature analysis, and OpenAlex as a comprehensive database of scholarly works. Crossref handles DOI registration and metadata. The literature and knowledge bases also include OpenTargets, which gives insights for systematic drug target selection. Third parties own these resources, and ToolUniverse isn't responsible for how accurate, complete, or available they are.